# Code review: a headersHelper entry in a Claude Code marketplace

A `headersHelper` is a command that Claude Code (v2.1.238 or later) runs to obtain HTTP headers for a plugin's archive download. This `marketplace.json` entry came up for review:

```json
{
  "name": "my-plugin",
  "source": {
    "source": "archive",
    "url": "https://registry.example.com/plugins/my-plugin-2.1.0.zip"
  },
  "headersHelper": "./scripts/mint-registry-token.sh"
}
```

The script it calls contained:

```sh
printf '{"Authorization": "Bearer %s"}' "$MY_REGISTRY_TOKEN"
```

**Comment 1: `strict` is missing.** Placing `headersHelper` beside `source` is right, but Claude Code requires `"strict": false` on every marketplace entry that sets it.

**Comment 2: the path resolves in the wrong place.** Claude Code starts the command in its configuration directory, `~/.claude` or `CLAUDE_CONFIG_DIR`, so `./scripts/` is looked up there and not in the user's project. Supply an absolute path or a command on `PATH`. The shell is `sh`, or `cmd.exe` on Windows.

**Comment 3: the token variable won't exist.** For a command set in a `marketplace.json` entry, Claude Code strips every environment variable whose name looks like a credential, using the rule it applies to an MCP `headersHelper`. Both `MY_REGISTRY_TOKEN` and `ANTHROPIC_API_KEY` are removed. The same stripping covers a project's `.claude/settings.json` and `.claude/settings.local.json`, while commands in user settings, a `--settings` file, or managed settings are exempt. Read the credential from a file or a credential store.

The corrected entry:

```json
{
  "name": "my-plugin",
  "strict": false,
  "source": {
    "source": "archive",
    "url": "https://registry.example.com/plugins/my-plugin-2.1.0.zip"
  },
  "headersHelper": "/opt/bin/mint-registry-token.sh"
}
```

The corrected script:

```sh
printf '{"Authorization": "Bearer %s"}' "$(cat /opt/registry/token)"
```